**Half our archive is scanned paper. Am I right that Claude can search scans by their content through PaperOffice, and not just by filename?**

Yes. The PaperOffice plugin for Claude finds documents by what they say, and scans are included. It searches in four ways: full text, OCR (optical character recognition, which turns an image of text into readable text), meaning and entities. After a document is found, Claude can read both its text and the fields that were extracted from it. Each extracted value comes with its place in the original document, so a figure Claude reports can be traced to where it appears on the page.